"Nothing goes out or gets saved until you say so" is how Anthropic states the user's control over Claude's work inside Microsoft apps. Review looks different from app to app: in Word the edits show up as tracked changes, in Excel the cells are highlighted, and in Outlook the drafts wait for the user. Anthropic's overall claim is that each edit made through Claude for Microsoft 365 can be reviewed.